A hobbyist is building a note-taking helper for her book club's weekly calls. The helper has nothing to show on camera, and she has spent an evening looking for the line of code that switches its picture off after it enters the room.

According to the Windows Meeting SDK guide in the partner-built Zoom plugin, found in Anthropic's knowledge-work-plugins repository, no such call is needed in its example. A bot's video is off by default when it joins a meeting with `isVideoOff = true`. The guide's advanced bot therefore does only one thing with `IMeetingVideoController`, the object for video features: it registers an event listener.

```cpp
IMeetingVideoController* videoCtrl = meetingService->GetMeetingVideoController();
videoCtrl->SetEvent(new VideoEventListener());
// Video off by default when joining with isVideoOff = true
```

She should set `isVideoOff = true` when joining, since the default depends on that condition.